**Six features that Threads do not support in the Claude Messages API**

Six names make up the Claude Messages API's list of things that Threads do not support: `"thinking"`, `"inference_hooks"`, `"hipaa"`, `"fallbacks"`, `"context_management"` and `"cache_control"`. Each refers either to a field of a request or to a setting of the organization. They appear as items of `unsupported` when the error code is `"thread_unsupported_request"`, and the type that enumerates them is called `ThreadUnsupportedFeatureName`.

```json
{
  "error_code": "thread_unsupported_request",
  "unsupported": ["fallbacks", "inference_hooks"]
}
```